Before running an unfamiliar setup command, a cautious bookkeeper wants to know whether it will change anything on his Mac. He also wonders whether he can type a friend's phone number after the command to let that friend text his assistant.

The command is `/imessage:configure`, from the iMessage plugin for Claude Code (`imessage@claude-plugins-official`). It is user-invocable, so he can run it himself, and it only shows status. Its front matter lists the tools it is allowed:

```
user-invocable: true
allowed-tools:
  - Read
  - Bash(ls *)
```

Those cover reading files and running `ls`. Any arguments he passes are unused, so a phone number typed after the command does nothing. Adding a sender is done separately, with `/imessage:access allow` followed by the person's phone number or email handle.